Palo Alto Networks Unit 42 and CrowdStrike supplied two measures of attacker speed cited in Anthropic's "Seven security projects for defenders to start now" (December 18, 2026). In the fastest quarter of cases Unit 42 investigated, attackers went from initial access to data exfiltration in 72 minutes. CrowdStrike found that in 2025 criminal intruders took 29 minutes on average to move from the first system they compromised to another, and the fastest took 27 seconds.